Streaming support for a Claude customer service chatbot is implemented in four steps. First, use the Anthropic Streaming API so that responses are streamed. Second, prepare the front end to handle chunks of text as they come in. Third, show every chunk on arrival, which simulates real-time typing. Fourth, add a mechanism that saves the full response, so a user who navigates away can view it after returning.